Anyone building a document summarizer with Claude has more to weigh than prompt wording and evaluation scores. Summaries produced by an AI have limitations, and their use carries ethical implications, both of which deserve thought during design. Considering these two matters is the sixth and final best practice named by the Claude Cookbook guide "Summarization with Claude" (August 2024), a guide whose worked material centers on legal documents.